**I'm writing an onboarding script for our Claude Console org and want it to mint a fresh API key for each new hire. Which Admin API endpoint does that?**

No endpoint does it, because the Claude Admin API cannot create API keys. New keys are made in the Claude Console at platform.claude.com, so that step has to sit outside your script.

Much of the rest of onboarding can still be automated. The Admin API manages organization invites, members and their roles, and workspaces and their members. Inviting a member counts as a sensitive action in a Console organization, and by default it requires an access token with the `org:admin` scope. Once a key exists, the Admin API can read it, rename it, and change its status.